Each time a tool call finishes, Claude Sonnet 4.5 and Claude Haiku 4.5 learn how many tokens of their 200k context window they have consumed and how many remain, so they need not guess. The Claude API supplies the numbers on its own, in a line such as `<system_warning>Token usage: 35000/200000; 165000 remaining</system_warning>`. Your application code should not construct or send that line. These updates are part of context awareness, an automatic feature found only on those two models.